# Decision Guide: Which Customer Evidence Applies to Analyst Work With Claude

An investment team considering Claude for analyst work will find three relevant statements on Anthropic's Claude for financial services page. Each answers a different question and is the claim of the customer or partner who made it.

**If the question is whether Claude fits where analysts already work,** the relevant statement concerns Claude for Excel. A customer said its investment professionals "live in data and analytical models, and Claude for Excel meets them there." It listed three uses among its analysts: building and updating coverage models, separating signal from noise, and pressure-testing their work. It characterized the gain as a step-change in efficiency and gave no figure.

**If the question is which model handles spreadsheet tasks better,** the relevant statement compares two models directly. A customer reported that Claude Fable 5 beat Opus 4.8 on its everyday spreadsheet suite at every effort level. Claude Fable 5 also took fewer turns and finished runs 25–30% faster. The result comes from that customer's own suite, so it describes performance on those tasks.

**If the question is what research stands behind the answers,** the relevant statement is from a data partner. It says that Morningstar and PitchBook bring decades of independent, analyst-backed intelligence to Claude, "so users aren't just getting faster answers. They're getting better ones." The partner frames the aim as supporting investors' decisions across both public and private markets.

The three statements are separate. The spreadsheet comparison names model versions but does not mention Claude for Excel, while the Claude for Excel and Morningstar and PitchBook statements name no model version.